**`org_entra_tenant_linked` and `org_entra_tenant_unlinked`**

`org_entra_tenant_linked` is the Claude Compliance API activity type recorded when a Microsoft Entra tenant was linked to the organization, and its object is `OrgEntraTenantLinked`. `org_entra_tenant_unlinked`, with the object `OrgEntraTenantUnlinked`, is recorded when a Microsoft Entra tenant was unlinked from the organization. Both are returned by `GET /v1/compliance/activities`, and both include `entra_tenant_id`, a string holding the directory (tenant) ID of the Entra tenant involved.